**`stop_reason: "refusal"` in the Claude Messages API**

`stop_reason: "refusal"` marks a Claude Messages API response as a refusal, meaning that a safety classifier declined the request. The HTTP status is 200, so the call does not surface as an error. The field to test is `stop_reason`. Detection logic should not depend on `content`, or on the `category` and `explanation` fields of `stop_details`: `content` may be empty or may hold partial blocks, and the other two can both be `null`. An abridged response body:

```json
{
  "stop_reason": "refusal"
}
```